A city tram operator runs a planning agent on Managed Agents. Ridership data and a route-change proposal are already stored with Anthropic, and the developer's stopgap has been pasting their contents into the chat.

Pasting is unnecessary, because Managed Agents can use files from the Files API in two ways. One is to mount the file in the session's sandbox. The other is to refer to its `file_id`, the unique ID returned at upload, in a `user.message` event. The developer might mount the ridership data and name the proposal's `file_id` in the event that asks for a review.

Usage differs by product: the Messages API instead takes a `file_id` in a `document`, `image` or `container_upload` block. Using a file in one session does not tie it to that session, and any API key with access to the workspace can still reach it.